Years ago, Henrik configured his company's proxy to drop any header it did not recognize and to tidy up request bodies on the way through. He is now preparing the same proxy to carry Claude Code traffic for the embedded software team.

That cleanup conflicts with what Claude Code needs from an LLM gateway, the product that relays its requests to a model provider. The gateway must forward three things unchanged, in both directions:

- the `anthropic-beta` header
- the `anthropic-version` header
- the request body

Claude Code features depend on these values and break without them. Henrik adds both headers to what the proxy passes through, and he switches off body rewriting for Claude Code's path so that the body goes through exactly as it was sent.